**Q: I'm evaluating research plugins for our deal team and want the exact tool names. What does Specter offer in Claude for company data?**

Specter's Claude marketplace listing includes ten tools that begin with `get_company_`:

- `get_company_profile`
- `get_company_intelligence`
- `get_company_competitors`
- `get_company_acquisitions`
- `get_company_funding_rounds`
- `get_company_ipos`
- `get_company_latest_revenue`
- `get_company_latest_valuation`
- `get_company_news_signals`
- `get_company_investor_interest_signals`

The plugin also has `find_company`, one of its lookup tools. Specter's description of the plugin says users can explore funding histories, talent moves, revenue and valuation estimates, and competitors, so Specter presents revenue and valuation as estimates. The data behind the plugin is Specter's proprietary data and live signals.